Lucia administers Claude Enterprise for a software company and wants an analysis of how only the customer success team uses Claude. She has been keeping that team's names in a spreadsheet and isn't sure how to apply it as a filter.

Smart reports, which analyze a sample of a team's transcripts, can be filtered by groups that use role-based permissions. A group can come from two places. Lucia can create it manually in Organization settings > Groups. If her organization uses SCIM directory sync, she can sync groups from the company's identity provider (IdP).

With a customer success group in place, she selects it as the team when creating the report under Analytics > Smart reports. Smart reports are off by default, so an Owner or Primary Owner must have enabled them in Organization settings > Capabilities.